The standalone Claude Science desktop app has closed. Claude Science, which adds tools for scientific research to Claude, has moved into Claude itself and is now turned on there. It is in beta and needs a Pro, Max, Ultra, Team or Enterprise plan. People who used the standalone app before can add their work to Claude at claude.ai/move-claude-science, and a migration FAQ is available for them.